Reading every message of a Claude Enterprise chat through the Claude Compliance API does not necessarily reveal every artifact Claude made there. The `artifacts` array in a Get chat messages response lists versioned documents but leaves out one type, the code artifact, recognizable by an ID that starts with `cart_`. To retrieve those, call List code artifacts. Its results do not say which chat produced each item, so they cannot be matched to a conversation from that listing.